**Per-key cost, including usage with no API key**

Some Claude usage is authenticated by no API key, and in a breakdown made with `group_by[]=api_key_id` it appears under a null `api_key_id`. A report filtered to chosen keys can take in that keyless usage too, by including one blank entry next to the `apikey_...` IDs. For the listed keys, attribution makes no difference: anything the key authenticated is selected. The filter is `api_key_ids[]` (blank form `api_key_ids[]=`) on the Claude API's beta Get Cost By Dimension endpoint, `GET /v1/organizations/analytics/cost`.